A bakery owner on Claude Pro wants her accountant to leave notes on a budget doc. So far she has printed it and collected handwritten remarks.

She can invite the accountant to the artifact by email, a beta feature on Pro, Max, Ultra, Team and Enterprise plans:

1. Open the artifact and click "Share."
2. Type the address in the field at the top. It is labeled "Invite people by email" on Pro, Max and Ultra plans and "Add people" on Team and Enterprise plans.
3. Select the Invite option that shows the address.
4. Under "Their access," choose "Viewer," "Commenter," or "Editor." For notes, she picks "Commenter."
5. Click "Invite."

On Team and Enterprise plans, typing the address of someone in one's own organization adds that person directly instead of sending an invitation.